**Our job queue already re-runs failed tasks, so the Anthropic Python SDK's own retries double up. What setting controls them?**

The option is `max_retries`, and its default is 2. Pass `0` when you build the client, and none of that client's Claude API requests are retried by the SDK:

```python
from anthropic import Anthropic

client = Anthropic(max_retries=0)
```

If one call runs outside the queue and should be more persistent, give that request its own value through `with_options()`:

```python
client.with_options(max_retries=5).messages.create(
    max_tokens=1024,
    messages=[{"role": "user", "content": "Draft a status update."}],
    model="claude-opus-5-6",
)
```

The constructor argument sets the default for all requests on the client. The `with_options()` form overrides that default per request, here allowing up to five retries.